**Q: Where's the button for admin keys in the Claude Console, and is there anything to watch for before I click it?**

Sign in and open the Admin keys page at `platform.claude.com/keys/admin-keys`. You need the admin role in a Claude Console organization. Click **Create admin key**, enter a name, select a key expiration, and click **Add**. The full secret appears only once, so store it in your secrets manager.

Watch for Safety Cases access. If the Safety Cases API is available to your organization when you create the Console Admin API key, that key can also read and respond to the organization's Safety Cases. You can't leave this access out, so limit who can create keys and who holds them. If the key must read the Activity Feed, enable the Compliance API before creating it.